You clicked **Continue** on Google's consent screen, and now the Claude Console for Claude Models on Google Cloud (Anthropic managed) fails to connect and wants another attempt. One known cause is an unselected checkbox. On the next try, pick the Google account that you use in the Google Cloud console and check whether Google displays a box to tick. If it does, select it and then click **Continue**. Its label reads **See, create, edit, and delete your Anthropic-managed Claude Platform resources**.